# Troubleshooting: a connector works in Claude Code but fails in the Office add-in

**Applies to:** remote MCP servers used as connectors in Claude for M365 (Excel, PowerPoint, Word, Outlook) on Amazon Bedrock, Google Cloud Vertex AI, Microsoft Foundry, or an LLM gateway.

**Why the results differ:** Claude Code and Claude Desktop don't enforce CORS, the browser's cross-origin rules. The add-in calls connectors from `https://pivot.claude.ai`, and the browser drops responses that carry no CORS headers.

**Check the error responses.** A `401` without `Access-Control-Allow-Origin` can't be told apart from a network failure by the add-in. The MCP server has to send that header, set to `https://pivot.claude.ai` or `*`, on successes and errors alike. Its `OPTIONS` preflight needs a 2xx answer that demands no credentials.

**Check how the metadata is advertised.** If the server names its OAuth protected-resource metadata only in the `WWW-Authenticate` header of a `401`, with nothing at a well-known path, it must add `WWW-Authenticate` to `Access-Control-Expose-Headers`. The add-in ignores an address in that header that isn't on the MCP server's own origin.

**Check the metadata's content.** The add-in uses it only if `resource` is on the MCP server's origin, at the server's path or a parent path. Of `authorization_servers`, it reads the first entry alone.

**Check the authorization server.** When users sign in, this server needs CORS as well. Its metadata and token endpoints must return `Access-Control-Allow-Origin`, and the browser sends them no preflight. The registration endpoint must return the same header, answer a preflight, and allow `content-type`. If it sits on the MCP server's own origin, it must also allow each name in the connector entry's `headers`.